**Q: Odd one. Short answers from our agents work fine, but long ones fail. This is self-hosted Claude Managed Agents behind a model gateway, and replies are streamed. What should I change?**

Turn off buffering in the model gateway, the service that your server's model calls pass through. When buffering holds a streamed reply past `limits.stream_idle_timeout` (5 minutes by default), the server retries until the turn fails.

If you can't disable buffering, turn off streaming in self-hosted Claude Managed Agents instead. Raise the read timeouts of the gateway and its proxies to match `limits.model_call_timeout` (20 minutes by default). Switch to the `gateway` provider if you're on another, first removing settings that it doesn't accept. Then set `inference.gateway.streaming` to `false` and apply the change.